**I've used MyGeotab for years. I heard the Claude plugin has dedicated tools for things like VINs, faults and emissions. Is that true?**

It is, going by the tool names. The Claude marketplace listing for the MyGeotab MCP plugin includes seven tools named for vehicles, devices, faults and compliance. `DecodeVins` is the one named for VINs (vehicle identification numbers), and `DismissFaults` is the one named for faults. Two refer to emissions: `EmissionEnrollDevices` and `GetEmissionComplianceDeadline`. The remaining three are `GetDevicesInformation`, `GetPostedRoadSpeedsForDevice` and `GetHosRuleSets`. All seven belong to the plugin's list of 24 tools. The listing separately says that users can acknowledge faults and keep track of diagnostics and compliance across their fleet.